**Design note: how an MCP client finds content on a server**

*What exists now.* In the Model Context Protocol (MCP), Resources are addressed by URI, and the specification describes the `file://` scheme as identifying "resources that behave like a filesystem". The listing operation, `resources/list`, is flat. Resource templates describe the URIs that a server accepts. One published extension touches directories: the Skills extension from the Skills Over MCP Working Group reads files through Resources and defines optional directory reading. It has no dependency on filesystem write operations.

*What the Filesystems Working Group is chartered to investigate.* Agent platforms are converging on presenting services to models as filesystems, which together with the `file://` definition motivates the group. Two of its work areas cover discovery.

The first is scoped listing and directory traversal. A hierarchy-aware listing would be scoped to a URI. One operation would enumerate a single level below that URI, in the manner of `readdir`, and another capability would traverse an entire subtree. The group will also study how both relate to the flat `resources/list`.

The second is server-side search. Search and glob matching would be evaluated by the server, so a client looking for particular content would not need to list and read every resource. This goes further than resource templates do.

*Consequence for implementers.* Scoped listing, subtree traversal and server-side search are subjects of investigation, to be delivered through Extensions Track SEPs (MCP's numbered proposals). A design written today should not assume that an MCP server offers them as standard operations. The two working groups intend to coordinate on future resource operations that affect skills.